**Tracking long-running work without per-server conventions**

A Model Context Protocol (MCP) server can report the status of a slow operation through a resource, but hosts then have to understand that particular server's convention. Removing that burden was the reason given in SEP-1686, created 2025-10-20, for defining a mechanism at the protocol level with the same semantics for every client: the task primitive. Servers already tracking operations through resources, or simply preferring to, were left free to keep doing so under the proposal. SEP-1686 records a past design, so current requirements come from the MCP specification itself.